Each department of a community college has its own advising bot and its own workspace on Claude Platform on AWS. A developer wants to give every department head a small dashboard role that can pull spending and consumption numbers for that department alone.

The numbers come from the Usage and Cost Analytics API, but IAM access to it cannot be narrowed to a workspace. Two actions authorize it:

| Action | Route |
| --- | --- |
| `ListAccountUsage` | `GET /v1/organizations/analytics/usage` |
| `ListAccountCost` | `GET /v1/organizations/analytics/cost` |

Both are account-scoped. A workspace ARN on them has no effect, and the granting statement needs `Resource: "*"`. One central role can hold the two actions and feed the dashboards. When the developer later looks for these calls in CloudTrail, they are classified as Data events (high-volume, data-plane operations), not Management events.